**Q: We buy software, but we also sell our own platform and have a few reseller deals. How does Anthropic's SaaS review skill pick the right playbook?**

Before applying any playbook, the saas-msa-review skill in the commercial-legal plugin (anthropics/claude-for-legal) has Claude determine which side the company is on. If the counterparty is a SaaS vendor selling its platform, the company is purchasing-side. If the company is the SaaS vendor and the counterparty is its customer, it is sales-side. Where that isn't obvious, as in a reseller arrangement or a white-label deal, Claude is told to ask: "Which side is [company] on for this agreement — vendor or customer?" It then reads `### Sales-side playbook` or `### Purchasing-side playbook` from the config and notes the side in the output, so the reviewer knows which playbook was applied.